**Q: I'm new to the initiating-coverage skill in Anthropic's financial-services repo. Once the charts are drawn, does anything produce a list of them?**

A: Yes. The skill belongs to the equity-research plugin, and Step 5 of its Task 4 (Chart Generation) has Claude run a Python function named `create_chart_index()`. That function writes a text file, `chart_index.txt`, for the equity research report. The file lists three groups in order: the 4 mandatory charts, the 25 required charts and the 10 optional charts. The opening of the write step looks like this:

```python
with open('chart_index.txt', 'w') as f:
    f.write("CHART INDEX FOR [COMPANY] EQUITY RESEARCH REPORT\n")
    f.write("=" * 60 + "\n\n")

    f.write("4 MANDATORY CHARTS (Must be present):\n")
```

When it finishes, the function prints "✓ Created: chart_index.txt".